**Opening communication between an MCP App and its host**

The interface of an MCP App, an interactive UI delivered by a Model Context Protocol server, runs inside a host application and has to set up communication with that host. This is a one-time step that belongs in the app's initialization code. In the TypeScript `@modelcontextprotocol/ext-apps` package, the method that performs it is `connect()` on the `App` instance, and it is invoked a single time at startup.

```typescript
import { App } from "@modelcontextprotocol/ext-apps";

const app = new App({ name: "Get Time App", version: "1.0.0" });
app.connect(); // once, during initialization
```